**Security briefing: identities between the server and a model gateway**

Reviewers of a self-hosted Claude Managed Agents deployment that calls models through a gateway (`inference.provider: gateway`) need to track two identities: the server's and the caller's. The credential supplier, set in `inference.credentials.supplier`, decides which of them can reach the gateway.

*The server's identity.* The `azure` supplier serves gateways that validate Microsoft Entra ID tokens against their own app registration. Its token is issued to the server's own Azure identity, set up the same way as for Entra ID with Microsoft Foundry, and it names no person.

```yaml
inference:
  credentials:
    supplier: azure
    azure: { scope: "api://11111111-2222-3333-4444-555555555555/.default" }
```

Review `scope` closely. It should be the registration's application ID URI or application ID followed by `/.default`. Should it name a different resource, whoever runs the gateway could act as the server there. Check role timing too: where the registration requires an app role, the server's identity should hold it before the server starts, because a role assigned later counts only from the next token that the server gets.

*The caller's identity.* A gateway that has to know which person is calling can't learn it from an `azure` token and needs the `oauth_exchange` supplier. There, the server calls an HTTP callback that you build and tells it who created the session through the `principal` object. Two shapes occur:

- A single sign-on caller arrives with `issuer` equal to that caller's `issuer_url` and `subject` equal to the caller's subject.
- The server API key arrives as `{"issuer": "cma", "subject": "server"}`.

Confirm in the review that the callback code handles both shapes.